**`claude plugin uninstall` and project settings**

`claude plugin uninstall` is the Claude Code command for removing a plugin. In version 2.1.359, released January 5, 2027, it gained a more informative message. If the project's `.claude/settings.json` file still enables the plugin, the command says so, and it also explains how to disable the plugin just for yourself.

```
claude plugin uninstall
```